Hive-inspection notes at a beekeeping cooperative are summarized by a Python job on Azure Kubernetes Service (AKS). The pod has a Kubernetes token on disk, and the developer needs one function that turns it into a Microsoft Entra token for the Claude API.

Under Entra Workload Identity, this function is the token provider given to the Anthropic Python SDK as `identity_token_provider`. It reads the projected file inside the function body and sends it to Entra as the client assertion:

```python
import os
from pathlib import Path

import requests


def entra_token() -> str:
    federated_token = Path(os.environ["AZURE_FEDERATED_TOKEN_FILE"]).read_text()
    response = requests.post(
        f"https://login.microsoftonline.com/{os.environ['AZURE_TENANT_ID']}/oauth2/v2.0/token",
        data={
            "client_id": os.environ["AZURE_CLIENT_ID"],
            "grant_type": "client_credentials",
            "scope": "api://<APP_ID>/.default",
            "client_assertion_type": "urn:ietf:params:oauth:client-assertion-type:jwt-bearer",
            "client_assertion": federated_token,
        },
        timeout=5,
    )
    response.raise_for_status()
    return response.json()["access_token"]
```

`<APP_ID>` is the client ID of the app registration that represents the Claude API audience. `AZURE_CLIENT_ID` belongs to the managed identity, and the two are not interchangeable. The workload identity webhook injects all three `AZURE_` variables.